**Briefing: HaemoLink at Code with Claude**

*The product.* HaemoLink is a mobile app that addresses the crisis of doctors being unable to find blood. Its builder is Sumeet Doshi.

*The problem as framed.* The Code with Claude session description for Doshi's talk opened with one sentence on the stakes: "Every minute a doctor can't find blood a life is at risk."

*How it was built.* Doshi shipped HaemoLink "completely solo, with Claude as his build partner," in the words of the description. He was the only person on the build, and Claude was his collaborator.

*Status.* The description called HaemoLink "a real mobile app currently in active pilot with doctors." That status is the description's claim, and it reflects the time when the session was listed.

*What the talk was to cover.* According to the description, Doshi would share how he went from seeing the blood crisis to shipping the app.

*Elsewhere on the agenda.* The Code with Claude schedule also listed Doshi, under the HaemoLink name, in a Builder stage session titled "Same model, three different worlds: Japan, India, Australia," in the 13:15 – 13:45 slot. The other three people named for that session were Jason Bigman of Anthropic, Rye Smith of Spruik Co. and Yuta Hayashi of Determinant, Inc.